To request tokens while signing a person in with Claude, a beta feature, an app calls `https://auth.claude.com/v1/oauth/token`, which the discovery document names `token_endpoint`. To send authorization parameters in a request body, it uses `https://auth.claude.com/v1/oauth/par`, listed as `pushed_authorization_request_endpoint`. The authorization URL itself is built on `https://auth.claude.com/oauth/authorize`, a path with no `/v1` segment, and its field is `authorization_endpoint`.